A meeting reminder interrupted Oleksandr, a Claude Ship admin at a fintech company, near the end of enabling Claude's pull request reviews. He dismissed the last dialog without confirming it. Now he wonders whether he has to pick all eight repositories again.

He does not. In Code Review setup, the dialog he dismissed is titled **Choose what Claude does on these repositories**, and the normal way to finish is to click **Turn on** there. If the dialog is closed any other way, the selected repositories stay added.

What remains is turning Code Review on. Oleksandr goes to **Organization settings > Claude Ship** on claude.ai and uses the switch under **Review** again. He can confirm the result by opening a test pull request that is ready for review and watching for a check run named **Claude Code Review**.